**Q: Does the agent identity private key for self-hosted Claude Managed Agents have to be a PEM file on disk? I'd prefer it lived in KMS.**

A file is not required. The basic setup points the `key_file` setting at `signing-key.pem`, the key the server uses to sign short-lived JSON Web Tokens naming each agent. Two other settings keep the private key out of files:

- `key_secret` uses your secret manager.
- `kms_key` uses AWS KMS or Google Cloud KMS.

Since you want KMS, choose `kms_key`, provided your service is AWS KMS or Google Cloud KMS. A team that would sooner store the key in its secret manager picks `key_secret`. The self-hosted server's configuration reference describes both settings.